Which hooks, formats and angles win is a question a Meta advertiser can approach by connecting video attributes to performance. The attributes on offer for any video are its pacing, proof types, awareness stage, message angle, offer, call to action (CTA), overlay text, transcript, and its hook both as spoken and as shown on screen. Supplying them is part of what the Claude marketplace listing attributes to Extuitive's plugin Lena.